**Bubble in the Claude marketplace**

Bubble is an app-building platform listed as a plugin in the Claude marketplace. The plugin lets a person build web apps and native mobile apps on Bubble while working in Claude. The database, the user accounts and the hosting come with the app, and every part of what gets built can be seen and changed visually.

Claude does this work through the Bubble MCP, which is in beta. A session can begin in either of two ways: Claude creates a new app in the user's Bubble account, or it connects to an app the user already has. The user then describes the screens and logic they want, and Claude builds them. Along the way Claude shares preview links, so the user can watch the app take shape.

Where the app runs determines how much setup is left to the user. According to Bubble's listing, the app runs on Bubble itself, which means there is no separate database, login system or host to set up. The listing names four things that come included: user accounts, privacy rules that control who sees what, hosting, and security.

Bubble's listing also describes who uses the platform. It says that founders and teams build SaaS products, marketplaces, client portals and internal tools on Bubble, and it puts the number of builders using Bubble at more than 6 million.